A worker host that injects its settings through the process environment does not need to repeat them on the command line when it serves a self-hosted Claude Managed Agents environment with the `ant` CLI.

```sh
export ANTHROPIC_ENVIRONMENT_ID=env_...
export ANTHROPIC_ENVIRONMENT_KEY=sk-ant-oat01-...
ant beta:worker poll --workdir /workspace
```

Both the environment ID and the environment key are picked up from those variables because the matching flags were left out. To use a different key for one run without touching the exported value, pass `--environment-key`, which takes precedence over `ANTHROPIC_ENVIRONMENT_KEY`.